# How to Price Advisor Consultations in a Managed Agents Session (Python)

An advisor in Claude Managed Agents is a stronger model that the working model consults mid-turn, and each consultation runs as its own thread. These steps use the Python SDK with the `managed-agents-2026-04-01` beta; the typed roster shape for advisors needs `anthropic>=0.121.0`. The variable `session` is the object returned by `client.beta.sessions.create`.

**1. Prepare a money formatter.** Amounts in `usage.list_cost` are integer strings in minor units of USD. The string `"131"` stands for $1.31, so divide by 100.

```python
import anthropic
from decimal import Decimal

client = anthropic.Anthropic()
BETAS = ["managed-agents-2026-04-01"]

def usd(money) -> str:
    return f"${Decimal(money.amount) / 100:.2f}"
```

**2. Collect the advisor thread ids.** List the session's events and keep the `session.thread_created` events whose `agent_name` is `anthropic.advisor`.

```python
advisor_thread_ids = [
    ev.session_thread_id
    for ev in client.beta.sessions.events.list(session.id, limit=1000, betas=BETAS)
    if ev.type == "session.thread_created" and ev.agent_name == "anthropic.advisor"
]
```

**3. Retrieve each thread.** Pass the thread id positionally and the session id as `session_id`. The result exposes token counts, the list cost, the advisor model and the status.

```python
for thread_id in advisor_thread_ids:
    thread = client.beta.sessions.threads.retrieve(thread_id, session_id=session.id, betas=BETAS)
    print(
        thread.agent.type, thread.agent.model, thread.status,
        thread.usage.input_tokens, thread.usage.output_tokens,
        usd(thread.usage.list_cost),
    )
```

**4. Read the session total.** Retrieving the session gives an aggregate `usage` with `input_tokens`, `output_tokens` and `list_cost`. The consultations from step 3 are already part of these figures.

```python
total = client.beta.sessions.retrieve(session.id, betas=BETAS).usage
print(total.input_tokens, total.output_tokens, usd(total.list_cost))
```

To sum several consultations, add `Decimal(thread.usage.list_cost.amount)` across the loop and convert to dollars once at the end.